**Worked example: reviewing a Python manifest**

Suppose an in-house lawyer runs the oss-review skill from the ip-legal plugin in Anthropic's claude-for-legal repository:

```
/ip-legal:oss-review ~/code/my-project/requirements.txt
```

Assume the scan surfaces 23 packages. Two of them show how the skill's instructions apply.

The first package lists a copyleft license in its metadata. Metadata alone is not enough to support that finding. The skill's quality checklist requires that the license text was actually read for any copyleft or non-OSI finding (non-OSI meaning source-available licenses such as SSPL, which are not open source), so Claude is to read the license before delivering the memo.

The second package has terms that Claude cannot confidently fit into any license family. The skill's instruction is to mark it "needs review." Calling it permissive is ruled out.

Because 23 is more than about 10 packages, the skill also has Claude offer a dashboard. For this review it would show counts by license family (permissive, weak copyleft, strong copyleft, AGPL, proprietary, unknown), the risk distribution, and a table of findings giving severity and package version. With only six packages, the threshold would not be met, but the offer still applies any time the user asks.

The review closes with a next-steps decision tree, following the `## Outputs` section of the plugin's CLAUDE.md. Five default branches exist: draft the X, escalate, get more facts, watch and wait, something else. These are a starting point and not a lock-in, so Claude is to tailor them to what this review produced, such as the unclassified package. The lawyer picks the branch.